Ravi manages software for a chain of garden centers. He is pasting a Google app's secret into the admin page for a Claude Desktop connection and wants to know what the page will and won't keep.

For a Claude Desktop managed MCP server, a client secret should be added only when the identity provider (the vendor's OAuth service) refuses sign-in without one. The Enterprise Admin Console stores a value in **Client secret** only for a Google OAuth client of the **Desktop app** type, and only when three conditions hold:

* The value begins with `GOCSPX-`.
* **Authorization server** is exactly `["https://accounts.google.com"]`, with no trailing slash.
* **Tenant ID** is empty.

For any other identity provider, Ravi would keep the secret on the device and use **Client secret helper script** instead.